**Q: What setups stop Remote Control from working in Claude Code with the "only available when using Claude via api.anthropic.com" error? I'd like the full list.**

Remote Control requires a direct connection to the Anthropic API, and four things route a session away from it:

* A `CLAUDE_CODE_USE_*` provider variable, for example `CLAUDE_CODE_USE_BEDROCK` (Amazon Bedrock) or `CLAUDE_CODE_USE_VERTEX` (Google Cloud's Agent Platform).
* `ANTHROPIC_BASE_URL` aimed at any host besides `api.anthropic.com`. This has blocked Remote Control since v2.1.196.
* `ANTHROPIC_UNIX_SOCKET`, which makes the session send requests through a local socket.
* An enterprise cloud gateway sign-in done through `/login`. Remote Control isn't supported there, and there is no variable you can unset.

From v2.1.219, the message names the cause that applies.